An IT administrator at a university keeps an inventory of everything that staff connect to Claude. A political science professor has asked for a connection to U.S. court records, and the administrator needs to write down how many tools it brings and which ones look up or fetch data.

The professor's request is for the CourtListener plugin for Claude, built and operated by Free Law Project. Its marketplace listing shows 14 tools. Seven of them are for search and data retrieval:

- `search`
- `get_endpoint_schema`
- `call_endpoint`
- `get_endpoint_item`
- `get_choices`
- `get_counts`
- `get_more_results`

This group makes up half of the total, and it goes with the plugin's stated abilities to search case law across federal and state courts and to retrieve full case metadata. The other seven tools deal with citations (three) and alerts (four), so the administrator's inventory entry can record the split as seven, three and four.